An email from the help desk gives Tomás, a sales manager, a web address and a long string of characters "for using Claude in PowerPoint." He doesn't know where either one goes.

Those two values are for the LLM gateway connection of the Claude add-in for Microsoft 365. An LLM gateway is a proxy that forwards requests to the model provider the company chose. Tomás opens the add-in, selects "Cloud provider or gateway" on the sign-in screen, and chooses Gateway. The web address is the gateway URL, which is the HTTPS base URL of the proxy, in a form such as `https://llm-gateway.example.com`. The long string is the API token from IT. After he enters both, the add-in checks the connection by sending a test request to the gateway. If that request succeeds, he sees the main add-in experience.